A procurement coordinator maintains her company's supplier records. On a typical day she adds a supplier, pulls up another, checks which documents and security reviews are on file, and removes one the company no longer uses. Can Claude be given tools for this work?

The Drata plugin listed in the Claude marketplace offers six vendor tools:

- Drata_createVendor
- Drata_getVendor
- Drata_listVendors
- Drata_listVendorDocuments
- Drata_listVendorSecurityReviews
- Drata_deleteVendor

The names map onto her day. Adding, opening and removing a supplier correspond to the create, get and delete tools. Drata_listVendors lists vendors, while Drata_listVendorDocuments and Drata_listVendorSecurityReviews list vendor documents and vendor security reviews. The listing names vendors among the areas that Drata's MCP (Model Context Protocol) server covers inside the Drata platform. She can add the plugin at claude.com/marketplace/plugins/drata using "Add to Claude".